**What counts as a false positive for a Safety Case, and do we need to remediate anything?**

*I'm worried we have to revoke keys or suspend someone every time a case comes in.*

You don't. Under the Enterprise Frontier Safeguards beta, a Safety Case is a false positive when Anthropic's automated safety monitoring misread the intent or the content of the messages. In that situation there is nothing to fix, and you respond with `no_violation`. A response is still part of the process, because responding confirms that you investigated. Removing access, blocking a user, and rotating a key belong to the outcomes that take `violation`: someone acting against policy without approval, an external user, or a stolen credential.